A computer science student is working in an unfamiliar codebase and wants to read each edit and command before Claude Code carries it out. So far, Claude has been moving ahead without stopping for routine approvals, because interactive terminal and VS Code sessions start in auto mode.

Manual permission mode is what he wants: in it, he approves most edits and commands himself. Inside a session, pressing `Shift+Tab` cycles through the permission modes, Manual included. To begin in Manual, he launches Claude Code from his shell like this:

```bash
claude --permission-mode manual
```

Manual mode is safe, but it has two costs. After the tenth prompt, people start approving without reading. And nothing moves while he is away from the keyboard, so a task left running over lunch sits waiting at the next prompt.